`BadgeIssuedAt` in the C# and Go SDKs, `badgeIssuedAt()` in Java and `badgeIssuedAt` in PHP are all names for the `badge_issued_at` field of a Claude Academy enrollment, one member's record in one course. The Admin API returns it to Claude Enterprise organizations, and it tells whether and when the member got the course's badge. Completion is a separate question, answered by `status.type` being `completed`, because some courses have no badge and a badge can be deleted or revoked.

```json
"badge_issued_at": "2026-10-08T18:04:10Z"
```